An incident-triage bot for on-call engineers, running on Claude Opus 5.5, trims old log outputs from its history. An engineer wants to measure the damage and opens a pull request against the live service's request builder.

That is the wrong file to change. Claude Opus 5.5 has preserved thinking, where trimming old tool results invalidates the `thinking` blocks after the edit. With `drop_block`, the request loses that reasoning instead of failing as it would with `error`.

In the three-arm protocol, which validates a migration against the project's eval, this measurement is Arm 2. It uses the same unfixed harness, log trimming included, and sets `drop_block` in the eval runner's configuration, never in production code. The engineer closes the pull request, adds the setting to the eval runner, and runs the frozen incident conversations through the bot exactly as it behaves today.